**Q: I keep hearing about plugins for Claude Code. What is one, physically? Some kind of compiled extension?**

It is an ordinary directory, with nothing compiled. A Claude Code plugin holds skills, agents, hooks, and MCP servers, along with a JSON file named `plugin.json`. That file is called the manifest, and it gives the plugin its name.

Claude Code loads the whole directory as one unit. Because the pieces travel together, you can hand the plugin to other people, install it in several of your projects, or publish it to a marketplace where others can get it.